A hotel chain's concierge bot sends the same long block of property information to the Claude API on every request. The developer believes that the repeated text is being reused cheaply, but he wants a quick way to be sure before measuring costs.

The quick health check for prompt caching has three parts:

- Cache breakpoints are set.
- The cached prefix, the leading part of the prompt meant for reuse, contains no dynamic content.
- `cache_read_input_tokens` is nonzero in responses.

He goes through them in turn. The breakpoints are in place. The prefix, however, opens with the current time, which is dynamic content, so he takes it out of the cached portion. Finally he reads `cache_read_input_tokens` in the responses to confirm that reads are happening. The check matters because cache invalidation is usually silent, and an unhealthy cache makes every later cost measurement inaccurate.